An intern has been asked to write the background part of a report on a company the firm is starting to cover, and so far he has one sentence about each executive. That is far too little under the quality checklist in the initiating-coverage skill, which sits in the equity-research plugin of Anthropic's anthropics/financial-services repository. The Company Overview of an initiation report, budgeted at 6-12 pages, must cover five things: the company description, history and milestones, management bios, products/services detail, and the competitive landscape. The bios have a specific length of 300-400 words each, for 3-4 executives, and the checklist capitalizes "EACH" to make clear the count applies per person. His one-line entries each need to grow to at least 300 words.